**Q: I'm new to skills in Claude. If I want to hand one to a single coworker on our Team plan, do I need to ask an owner to approve it first?**

No owner approval is needed. Sending a skill to specific colleagues is called peer-to-peer sharing, and any user in a Claude Team or Enterprise organization can do it as long as the **Skill sharing** toggle is enabled for the organization. Your coworker will find the skill in the **Shared with you** section of Customize > Skills. It's view-only for them and stays off until they enable it. After that, they're free to disable it or delete it from their list.